Naming a town and getting back a Minecraft world with its real streets, houses and hills is what Pagespool's plugin offers, according to its listing on the Claude marketplace. The idea is that a person can walk down their own street inside the game. This plugin goes by the name Real City Map Design for Minecraft. Mojang and Microsoft have not approved it and are not associated with it, the listing says, and it is not an official Minecraft product.